**Doesn't the Claude API block dangerous URLs like `file:` or `javascript:` for the browser use tool? What does my `navigate` handler actually need to do?**

The API doesn't filter the URLs Claude opens, so it can't reject one for you. In the `browser_toolset_20260801` toolset, that job falls to your handler for `navigate`, the member tool that loads pages. It should work in this order:

1. Accept the history keywords `"back"`, `"forward"`, and `"reload"`.
2. Treat a URL without a scheme as `https://`.
3. Parse the URL and return an error result for any scheme other than `http` or `https`, such as `javascript:`, `file:`, `data:`, or `chrome:`.

Check the scheme with a URL parser rather than by comparing a string prefix.